An astronomy club's agent fetches telescope image files, and its developer wants Claude told the size of each file from the first moment. She adds a byte count to the entry that announces the start.

That entry is invalid in the browser use tool (`browser_toolset_20260801`). Download entries in a `browser_state` block's `state_changes` may hold only the fields their `type` declares. Beyond `download_id` and `url`, `download_started` declares nothing. `download_completed` accepts `path` and `size_bytes`, a non-negative integer, and `download_failed` accepts `error`, the browser's reason if it gives one.

```json
[
  { "type": "download_completed", "download_id": "dl-1", "url": "https://example.com/m31.zip", "size_bytes": 912044 },
  { "type": "download_failed", "download_id": "dl-2", "url": "https://example.com/m42.zip", "error": "Connection reset" }
]
```

These extras are optional. The line the API renders for Claude shows them only when the application sends them, so the first line above has a size and no saved location.